**`betas_disabled` with `switch` off**

Isaac borrows an old spare laptop from his school district's storeroom to test the gateway. The session never asks the provider to review anything, even though he never touched that setting.

His Claude Desktop diagnostic report shows a `not_requested` line with reason `betas_disabled` and `switch` set to `off`. That combination means **Server-side Auto mode checks** (`inferenceGatewayAutoModeServerChecks`), the setting that makes sessions ask the provider for the Auto mode review, is off on this device. There are three possible causes: someone turned it off, Claude Desktop can't read the key's value, or the key isn't set on an earlier version of Claude Desktop, where the default is off. Isaac turns the setting on for the device. Since this laptop runs an earlier version, he can update Claude Desktop instead.